Claude in Chrome, the Chrome extension for paid plan users, is suited to three kinds of work. The first is taking action on specific websites: filling forms, clicking buttons, navigating interfaces and making changes to live pages. The second is repeating well-defined, proven workflows through skills or shortcuts, which are workflows the user has saved for reuse. The third is specific, targeted tasks or information gathering that happen behind a login or rely on the user's permissions.